A TRES Finance rollup rule may carry a `startDate` of "0001-01-01" or an `endDate` of "9999-12-31". These values are sentinels, and they may not parse if they are passed along in a query, so Claude is told to leave the affected bound out. An unbounded date range is not treated as a problem in review: it is considered normal, even preferred, and produces no finding. This handling is specified by the `tres-rollup-review` skill in the TRES Finance plugin for Claude Code.